# Two secrets, one header: a short lesson

An *API key* and an *authentication token* are two ways for an Anthropic SDK client to identify itself. They once had separate headers, so a client built on Python v1, TypeScript v0, or C# v12 that held both simply sent both. In the SDKs for Claude API version `2026-10-21`, both use `Authorization`, and a client therefore holds one credential. In the C# `Anthropic` package v13, for instance, that credential is `ApiKey`, `AuthToken`, or `ClientOptions.Credentials`.

The change matters most where two parties each want a secret. Consider a gateway, a server that sits between an application and the Claude API, which checks callers by token while the API behind it checks a key. The token becomes the client's credential, and the key is set by hand as an `X-Api-Key` default header.

In the Python `anthropic` SDK v2:

```python
client = Anthropic(auth_token=token, default_headers={"X-Api-Key": key})
```

In the TypeScript `@anthropic-ai/sdk` v1:

```typescript
const client = new Anthropic({
  authToken,
  defaultHeaders: { "X-Api-Key": apiKey }
});
```

Both secrets now reach the gateway, which has one more duty. The Claude API expects one credential for each request, so the gateway must remove its `Authorization` header before it forwards the request. What arrives at the API is then the key in `X-Api-Key`, a header in which the API still accepts a key.

**Check your understanding.** Which change is made outside the application's code? The removal of `Authorization`, which happens at the gateway.